**Q: CiteLLM tool list: how many, and which ones deal with the PDFs themselves?**

The CiteLLM connector for Claude provides 15 tools, and every name starts with the prefix `citellm_`. Seven of them are for handling and reading PDFs:

- `citellm_open_pdf_upload`
- `citellm_prepare_pdf_upload`
- `citellm_read_pdf`
- `citellm_read_pdf_pages`
- `citellm_search_pdf`
- `citellm_refresh_pdf_access`
- `citellm_delete_pdf`

Two of these have upload in their names, and two are read tools, `citellm_read_pdf` and `citellm_read_pdf_pages`. The other eight of the 15 CiteLLM tools cover evidence, exports, templates and usage. CiteLLM, which is listed in the Claude marketplace on claude.com, calls itself "the verification layer for answers from your PDFs."